**MCP (Model Context Protocol)**

MCP, short for Model Context Protocol, is an open standard for connecting AI tools to external data sources and services. In Claude Code, the connection comes through MCP servers, which give Claude new tools to work with. Those tools cover Slack, Jira, databases, browsers, and hundreds of other integrations.